**Add RBAC Group Member on the Claude API: where does the group ID go, and where does the user ID go?**

They go in different places. The RBAC Group's ID is the path parameter `rbac_group_id`, so it is part of the URL. The ID of the User you're adding is the body parameter `user_id`. Both are strings.

```
POST /v1/organizations/rbac_groups/{rbac_group_id}/members
```

```json
{
  "user_id": "user_01WxYzAbCdEfGhJkMnPqRsTu"
}
```

The URL says which group changes, and the body says who joins it. The endpoint is available to Claude Enterprise organizations only, and it can't modify the membership of groups provisioned by an identity provider (source type `"scim"`).